Among its topics, the "Claude Code: Foundations" webinar from Anthropic covers scaling Claude Code from one agent to a fleet. It describes moving from solo, one-off tasks to parallel agent teams, meaning several agents working at the same time, and frames that shift as something to do as a user's needs grow.